Lena, a management consultant, opens a chat inside her "Harbor merger" project in Claude Desktop on 3P and wants to charge that one conversation to a different client. She can't give the chat a label of its own.

The labels her firm set up are usage tags (beta, Claude Desktop 18.57950.1 or later), which an administrator defines and users fill in to show what work costs. For a project, users fill them in when they create it and in the **Tags** section of the project's page. Everything in the project gets the project's tags and can't have others.

If the whole project has the wrong client, Lena corrects it in the **Tags** section. For a single conversation that belongs to another client, she works in that client's project, or starts a chat outside any project if her administrator allows tags there (19.28495.1 or later).